**Something seems wrong with my AI app, and honestly I don't want to dig through all the data myself. Can Raindrop's plugin do the investigating?**

It can pass the work along. Raindrop's MCP server, listed in the Claude marketplace as a tool server for coding assistants, is able to hand an investigation to Raindrop Triage. Raindrop describes Triage as "our expert investigator for AI applications." The company's claim is that you go from "something looks off" to a code fix without leaving your editor. If you later want to check things firsthand, the same server also lets you query Raindrop events, signals, issues, conversations and memory directly.